**External ID and role names in EFS setup**

The external ID and role names for Enterprise Frontier Safeguards (EFS, beta) customer-owned storage come out right when you run the **Connect storage** command exactly as shown. After changing the organization ID, rerun the dialog's command; if Terraform stops over the changed ID, its message says what to add. CloudFormation differs when you changed `RoleDigest`, or changed the organization ID and your stack's name isn't the dialog's. Open the stack whose deploy succeeded, and check **Created time** (**Stack info** tab) and `BucketName` (**Outputs** tab) before acting.